**Plugin inventories and Claude Code safe mode**

A session launched with `--safe-mode` can report plugins in OpenTelemetry that never loaded, because in that mode Claude Code emits `claude_code.plugin_loaded` for non-loading plugins too. An inventory of active plugins should therefore treat those sessions separately. From Claude Code v2.1.169 onward they can be recognized by the value `"true"` (other sessions report `"false"`) in the event's `safe_mode` attribute.